An online retailer's nightly job opens a ticket the moment Anthropic's current results contain something its event store lacks. Some tickets close days later, when the event finally turns up.

The Claude Compliance API's daily Security posture check builds in a wait for two rows of its decision table. Row 10 is an attestation in the endpoint's response with no stored activity, or only activities older than `attested_at`. Row 11 is `status` `failed` with a `null` `current_value`, where the newest stored activity is absent or its value is not `control_failed`.

For both rows, read the Activity Feed again. Store and flag a placeholder, a stand-in record for the missing activity, only if nothing arrives within 15 days, which is the reach of the daily re-read of the feed. The first run for an organization is the exception: store the placeholder at once, with no review.